Every morning, Dana, an account manager on a Pro plan, asks Claude in Cowork to summarize her team's Slack messages. The job drags, because Claude opens the Slack app and clicks through channels one at a time.

What she is watching is computer use, a beta feature in which Claude operates desktop apps by clicking and typing on the screen. It runs in Cowork and Claude Code in Claude Desktop on Pro, Max, and Ultra plans. Screen interaction is slower than a connector, which is a direct integration with a service such as Slack, Gmail, Google Drive, or Microsoft 365.

Dana should connect Slack, along with the other tools she uses most. Cowork tries an available connector first, and pulling messages through a Slack connection takes seconds, while navigating Slack on screen takes much longer and is more error-prone.